# The Get Session Resource endpoint in the Claude API

Managed Agents, a beta part of the Claude API, runs agents in sessions, and a session can have resources attached to it. The Get Session Resource endpoint reads one of those resources. It is an HTTP GET request:

```
GET /v1/sessions/{session_id}/resources/{resource_id}
```

## Path parameters

Both placeholders in the path are strings. The first, `session_id`, says which session to look in. The second, `resource_id`, picks out the resource inside that session. A call therefore needs both identifiers and returns a single resource.

## Headers

Three request headers are defined for the endpoint, and the API reference marks every one of them as optional:

| Header | Type |
|---|---|
| `anthropic-version` | string |
| `anthropic-beta` | array of `AnthropicBeta` values |
| `anthropic-workspace-id` | string |

The `anthropic-beta` header is the only one of the three typed as an array. The other two carry a single string.

## Return value

A successful call does not always produce the same kind of object. The response is one of three types:

- `BetaManagedAgentsGitHubRepositoryResource`
- `BetaManagedAgentsFileResource`
- `BetaManagedAgentsMemoryStoreResource`

The last of these stands for a memory store attached to an agent session. Because one URL pattern serves all three types, code that calls Get Session Resource should be ready for a GitHub repository resource, a file resource or a memory store resource, depending on what the given `resource_id` refers to.